A Claude Code status line script that prints token totals will see zeros if it runs before any API response has come back. Those zeros come from `total_input_tokens` and `total_output_tokens`, the combined totals of tokens in the live context window. Both sit inside the `context_window` object of the session JSON on stdin, which reflects the most recent API response.

```bash
input=$(cat)
echo "$input" | jq -r '.context_window.total_input_tokens'
```